The Copilot Money connector, which gives Claude read-only access to data in the Copilot Money personal finance app, includes six tools for accounts, income, goals and net worth. Three concern accounts, and the other three concern monthly income, goals and net worth history:

```
get-accounts
get-account-balance-history
get-account-performance
get-monthly-income
get-goals
get-networth-history
```

The connector is currently unable to change transactions, categories, or budgets.